**Q: My new tool fits one of the agent-sdk-workshop's current categories, so I dropped the function into that server's `tools` list. That's the whole registration, right?**

A: That is half of it. Adding a Python Agent SDK tool to an existing category in the workshop's `tool_library.py` takes two edits. The function goes into the `tools` list of the category's `create_sdk_mcp_server()` call, and its full name goes into the category's name list in the `TOOL_CATALOG` dict. This example puts `send_slack_message` into `knowledge`:

```python
knowledge_server = create_sdk_mcp_server(
    name="knowledge", version="1.0.0",
    tools=[search_knowledge_base, read_document, send_slack_message],  # ← added
)

TOOL_CATALOG = {
    "knowledge": (
        knowledge_server,
        [
            "mcp__knowledge__search_knowledge_base",
            "mcp__knowledge__read_document",
            "mcp__knowledge__send_slack_message",  # ← added
        ],
    ),
    ...
}
```

The full name contains the category, which is why the string reads `mcp__knowledge__send_slack_message`.